The `{"type": "self"}` roster entry in Claude Managed Agents (beta) stands for the coordinator itself on its list of spawnable agents, and the coordinator sees it listed under its own name. Two naming rules apply to the roster: names must be unique across it, and no agent should be named `self`. In this Python SDK example the entry appears as "Engineering lead":

```python
lead = client.beta.agents.create(
    name="Engineering lead",
    model="claude-opus-5-6",
    multiagent={"type": "multiagent_20261001",
                "subagents": {"type": "enabled",
                              "predefined_agents": [{"type": "self"}]}},
)
```